**Briefing: frontmatter fields in the plugin-dev command samples**

*Subject.* The file simple-commands.md belongs to the command-development skill of the plugin-dev plugin in Anthropic's claude-plugins-official repository. It holds sample Claude Code slash commands. Frontmatter is the optional YAML block at the top of a command's Markdown file.

*Description, hint and model.* The `/quick-fix` sample at `.claude/commands/quick-fix.md` sets three fields and opens its body with `Quickly fix: $ARGUMENTS`:

```markdown
---
description: Quick fix for common issues
argument-hint: [issue-description]
model: haiku
---
```

One sample call is `/quick-fix button not responding to clicks`.

The `/research` sample at `.claude/commands/research.md` uses the same three fields with other values, among them `argument-hint: [topic]` and `model: sonnet`. Its body starts with `Research best practices for: $ARGUMENTS`, and one sample call is `/research API authentication patterns`. Four areas are assigned to Claude: how the project currently handles the topic, what the industry standards are, how the project's approach compares with them, and recommendations with concrete action items plus priority and effort estimates.

*Tool lists.* Neither of those samples sets `allowed-tools`, the field that lists tools for a command. It does appear in the skill's patterns. For code review, documentation and analysis, the read-only analysis pattern sets `allowed-tools: Read, Grep` and instructs Claude to analyze but not modify. For repository status and commit analysis, the git operations pattern names `Bash(git:*)` and embeds a shell command's output in the body:

```markdown
---
allowed-tools: Bash(git:*)
---

!`git status`
Analyze and suggest...
```